**One key or two with customer-owned storage?**

*Q: Our Claude Platform workspace will store data in our own bucket, which already has an encryption key. Can I just reuse that as the customer-managed key?*

Don't reuse it. A workspace that combines customer-owned storage with a customer-managed key (CMEK) has two keys, and they must be different keys.

The bucket's key is created along with the bucket, when you create the bucket and roles, and its job is to encrypt the bucket. The customer-managed key is created in your key management service (AWS KMS, Google Cloud KMS, or Azure Key Vault) and encrypts your data. The customer-managed key is the one you attach to the workspace in the Claude Console, so create a separate key for that purpose.